The head of research at a mutual fund oversees four analysts. One is hunting for new names, another has been handed an unfamiliar industrial company, and the other two keep existing holdings up to date. He wants to know whether a single Claude plugin is meant for all of these jobs.

Pinegap, an AI-powered equity research platform in the Claude marketplace, claims that range. According to its listing, Pinegap helps power the day-to-day fundamental research workflows of buy-side equity analysts and portfolio managers across hedge funds, mutual funds and RIAs. The listing says this runs "from idea generation and ramping up on new companies to ongoing maintenance research." Those three stages match his team's assignments, and a mutual fund is one of the three kinds of firm named. The description is the listing's own claim about the product.